**A fetched URL can carry data out**

Fetching a page sends a URL to a site, and that URL can carry data. An agent on Claude Managed Agents (beta) should therefore be able to fetch from the sites its work requires and no others, which makes the restriction on `web_fetch` a matter of security. Whether the environment is a cloud one or a self-hosted sandbox, both `web_fetch` and `web_search` should get an allowlist. The setting that holds it on each tool is `allowed_domains`.